**Q: Fast mode, 300K batch output, `computer_20251124`: which of these survive on Claude Opus 5.6 and Claude Sonnet 5.6? We run on Amazon Bedrock, if that matters.**

Plan on none of the three. Claude Opus 5.6 and Claude Sonnet 5.6 have no fast mode unless Anthropic's documentation lists it for the model, so check there before relying on it. The 300K batch output option is not offered on either one; their maximum output is 128K tokens. The earlier computer use tool version, `computer_20251124`, is unavailable as well, and running on Amazon Bedrock doesn't change that. This differs from Claude Fable 5.2, where Amazon Bedrock is the one platform on which `computer_20251124` doesn't return a 400.